**Q: I've been rounding everything to two decimals in my S&P Global earnings-preview-beta report. That's the house style, right?**

Only for EPS (earnings per share) and stock prices. The earnings-preview-beta report template from S&P Global sets a format for each kind of number:

- Revenue takes 1 decimal in $B ("$152.3B") and no decimals in $M ("$4,521M").
- EPS takes 2 decimals ("$1.47"), as do stock prices ("$172.35").
- Margins take 1 decimal with a % sign ("24.5%").
- Growth rates take 1 decimal with a +/- sign ("+5.2%", "-3.1%").
- Market cap takes 1 decimal in $B ("$562.1B").
- P/E ratios take 1 decimal with an 'x' suffix ("25.3x").